**Q: I lost the secret for one of our Claude API keys. If I update the key through the API, I get the whole key back in the response, right?**

Don't count on that. In the sample 200 response of the Claude API's beta Update API Key endpoint, `POST /v1/organizations/api_keys/{api_key_id}`, the key appears only in shortened form, in a field named `partial_key_hint`:

```json
"partial_key_hint": "sk-ant-api03-R2D...igAA"
```

That hint shows the beginning and the end of the key with the middle replaced by dots. The other fields of the sample `BetaAPIKey` object, such as `id`, `name`, `status` and `scope`, describe the key, and none of them contains the full secret.